A CAIS citation, in documents produced by Anthropic's Claude for Financial Advisors plugin, names a citation ID, a document and the pages cited. It has this form:

```
[CAIS citation <citation_id>: <document>, page <pages>]
```

The document also carries a CAISey session link, which points to the thread that the citation came from:

```
https://members.caisgroup.com/caisey/<session ID>
```

The final part of that link is the session ID. Claude needs both IDs when an advisor asks to see a cited page.